When plenty of leads arrive but the share of deals won keeps falling, the likely cause is lead quality or how fast the business responds, not its marketing. When a business spends more on a channel and each lead also costs more, that channel is saturating and is not scaling. Both readings are claims made by growth-pulse, the skill in Anthropic's Small Business plugin that has Claude connect growth data into a story.